**Picking the credential variable by the header your endpoint expects**

The right Claude Code environment variable depends on where requests go. For calls made straight to the Anthropic API with a Claude Console key, the credential travels in the `X-Api-Key` header, and the variable to set is `ANTHROPIC_API_KEY`. For an LLM gateway or proxy that checks bearer tokens instead of Anthropic API keys, the credential belongs in an `Authorization: Bearer` header, which Claude Code fills from `ANTHROPIC_AUTH_TOKEN`.